**We open a review ticket for each `request_id` our Inference hooks server sees. Why do some documents end up with several tickets?**

A `request_id` identifies a frame, and one file can arrive in more than one frame. File frames are the requests Anthropic sends your AI security server for uploads covered by file checks, a beta part of Inference hooks for Claude Enterprise organizations. Each frame has its own `request_id` and needs its own verdict. A document that a member attaches in a chat or a project can produce two frames, and nothing in them ties one to the other. If the member uploads that same document again, you get yet another frame. Your ticket count therefore tracks frames, and it doesn't tell you how many distinct files were uploaded.